To fit the view to the window in Claude Design, press Cmd+0 on Mac or Ctrl+0 on Windows; zooming in and out uses the same modifier with Plus and Minus. Layout guides are shown or hidden with Shift+G, which is different from grouping layers (Cmd+G or Ctrl+G) and ungrouping them (Cmd+Shift+G or Ctrl+Shift+G). A horizontal flip is Shift+H and a vertical flip is Shift+V on either platform. Copying, pasting, cutting a layer, and selecting all use Cmd on Mac or Ctrl on Windows with C, V, X, and A, in that order.